# Release briefing: Anthropic PHP SDK 0.53.0

Version 0.53.0 of the Anthropic PHP SDK was released on 2026-09-30, and its changes fell to three groups of developers.

**Developers of administration tools** received the most. The Organization API endpoints became generally available. The Admin API gained Claude Enterprise analytics, spend limits, and role-based access control (RBAC) groups and roles. Its analytics gained usage and cost reports broken out per user. Plugins and Plugin Marketplaces were added as well, and a plugin's org-wide installation setting could now be removed.

**Developers running Managed Agents** got more detail about how sessions stop and fail. Session idle events gained a refusal stop reason together with `stop_details`, which gives an event handler a way to tell a refusal from other reasons for going idle. Session errors gained repository error types. Code that branches on stop reasons or session error types should be extended to cover the new values.

**Developers using Model Context Protocol (MCP) tunnels**, a beta feature, saw two changes. The Tunnel object gained `transport`, which is read-only and so is something to inspect rather than set. The response to creating a tunnel began including the relay `token`. Because that token is one-time, the code that creates the tunnel is the place to read it.

The general availability announced in this release applied to the Organization API endpoints. MCP tunnels remained in beta in 0.53.0.